**Questions and answers: waiting and retrying with the Compliance API**

*How long should a client wait after a 429?*
The Claude Compliance API states the delay itself. A 429 Too Many Requests response has a `retry-after` header whose value is a number of seconds. The client waits that long and then retries.

*What happens to pagination during that wait?*
The cursor, which is the client's marker of its position in paged results, stays where it is. It must not be advanced after a 429, so the retry asks for the same page.

*Is a 500 always safe to retry?*
No. For 500 Internal Server Error, the answer depends on the `x-should-retry` response header, and the client reads that header before it tries again.

*Do 502, 503, 504 and 529 behave like a 500?*
They start from a different default. These four are transient, and the guidance is to retry them with exponential backoff, in which each wait is longer than the last. The same header can overrule that default: when `x-should-retry` is `false`, the client does not retry.

*Are there exceptions among those four statuses?*
Yes, three: local sessions that are temporarily unavailable (local sessions are those that run on users' machines), a delete that was not run, and Security posture errors.

*What should go to support when an error persists?*
The value of the `request-id` response header. Compliance API errors follow the standard Claude API error format, so the header arrives alongside a non-2xx status and a JSON body whose `error` object has a `type` and a `message`.